# Worked example: a vulnerability in a generated file, handled with Semgrep

Suppose a Semgrep scan raises a finding in a file that another part of the project generates automatically. The walkthrough below follows what Anthropic's case study of Semgrep says about the company's AI features.

**Gathering context.** Semgrep's AI features depend on prompt chains and evaluation loops that look beyond the flagged line. They reference inputs specific to the project, namely dependencies, prior fixes and dataflow traces, together with inputs from Semgrep's non-AI analyses.

**Locating the right place to fix.** A case like this appeared in Semgrep's model comparisons. Staff Engineer Bence Nagy said Claude 3.7 Sonnet was the only model that recognized a vulnerability in an auto-generated file and advised developers to fix the generating source instead of editing the output file directly.

**Proposing the change.** The Autofix + Remediation guidance feature, powered like Semgrep's other AI features by a variety of LLMs including Claude, suggests one-click code fixes. It also supplies the context developers need to understand a change and feel confident merging it.

**Checking the rest of the project.** "Claude provides additional detail on what developers need to check after implementing a fix and how to adapt other parts of their project," Nagy said, without naming a model version. According to the case study, this guards against a common problem in which fixing a vulnerability breaks existing functionality.

**Keeping what was learned.** As users triage findings and fix issues, the Memories feature learns and stores security-relevant context about the environment so that future false positives are eliminated.